`transparency_log_leaf_index` is an integer on Activity Feed events returned by the Compliance API's `GET /v1/compliance/activities`. It gives an event's position in the Access Transparency transparency log (beta). `anthropic_access` and `cmek_preserve` events carry it whenever the event has a leaf, meaning an entry in the log, and no other activity type ever does. The index is assigned when the event is appended, and it is not among the fields that make up the leaf.